**Q: What's in the `context` object my Python Agent SDK permission callback gets? And can I use its `signal` to detect cancellation?**

The third argument to a tool permission callback in the Python Agent SDK is a `ToolPermissionContext` dataclass with ten fields:

```python
@dataclass
class ToolPermissionContext:
    signal: Any | None = None
    suggestions: list[PermissionUpdate] = field(default_factory=list)
    tool_use_id: str | None = None
    agent_id: str | None = None
    blocked_path: str | None = None
    decision_reason: str | None = None
    title: str | None = None
    display_name: str | None = None
    description: str | None = None
    auto_mode_unchecked: bool = False
```

Don't build cancellation on `signal`. That field is only reserved for future abort signal support. The last field, `auto_mode_unchecked`, defaults to `False` and requires Python Agent SDK 0.2.194 or later.